The value-creation-plan skill is a set of instructions for Claude in the private-equity vertical plugin of Anthropic's GitHub repository anthropics/financial-services. It structures post-acquisition value creation plans by mapping revenue, cost and operational levers to an EBITDA bridge, the walk from a company's current EBITDA (earnings before interest, taxes, depreciation and amortization) to its target EBITDA. The plans include 100-day priorities, KPI (key performance indicator) targets and accountability frameworks. Its stated uses are planning post-close execution, preparing operating partner materials and building a board-ready value creation roadmap.